**Reading `resumption.type` and `token` in a finished batch**

The `resumption` object (C#, Go: `Resumption`) marks a paused request in the results of a Claude Message Batch that used the Resumable Messages beta. It sits in `stop_details` (Java, PHP: `stopDetails`; C#, Go: `StopDetails`) on the message of a `succeeded` result. When the object exists and its `type` is `available`, the request paused, and `token` (C#, Go: `Token`) contains the resumption token. Only those fields appear in this fragment:

```json
"stop_details": {
  "resumption": { "type": "available", "token": "Er0BCkYIBxgC..." }
}
```